An IT manager had an AI agent that did well in a trial, yet months later it was still a trial, and colleagues hesitated to hand it real tasks. monday.com's team would locate the problem in trust. Among the lessons from its agent-first rebuild, shared in Anthropic's August 20, 2026 article, is that adoption depends on trust as much as it does on capability. The team's reasoning is that product-market fit rests on users being confident and prepared to let agents into how work actually gets done. It names four things that decide whether agents get past pilot programs and into production: governance, permissions, transparency, and reliability. The manager stopped hunting for new features and reviewed the trial against those four.